A site reliability engineer reading a browser automation project wonders how its checks stay controlled when the real code drives a web browser, runs asynchronous work and reads settings from the machine it runs on.

The Browser Use Demo in Anthropic's claude-quickstarts repository handles these external dependencies by mocking them, meaning the tests substitute stand-in objects for the real ones. `BrowserTool` is mocked to avoid Playwright dependencies; Playwright is what the demo uses for browser automation. The `asyncio` event loops are mocked for controlled testing. Environment variables are mocked via `monkeypatch`.

The suite's `conftest.py` has fixtures for each of these areas: `mock_browser_tool` is the `BrowserTool` mock, `mock_asyncio_loop` gives a controlled event loop, and `mock_environment` handles environment variable setup.